**Troubleshooting: extended thinking is set, but Claude's thinking is missing**

*Symptom.* A Claude API request turns on extended thinking (the deprecated thinking type `"enabled"` with `budget_tokens`) and succeeds, yet thinking blocks are absent from the response, or they don't appear between tool calls.

*Check 1: a prefilled response.* A prefill is text that you supply as the beginning of Claude's reply. Under extended thinking, Claude thinks at the start of each assistant turn that you don't prefill. Models that accept prefill serve a prefilled request with thinking off. Remove the prefill if you want thinking.

*Check 2: the final assistant turn.* The last assistant turn in the request must begin with a thinking block. When it begins with anything else, the API serves the request with thinking off. Inspect how your code rebuilds that turn, and confirm that the thinking block is still first.

*Check 3: the interleaving beta.* Thinking between tool calls, called interleaving, needs the `interleaved-thinking-2025-05-14` beta when you use extended thinking. With the beta, Claude Opus 4.5, Claude Haiku 4.5, Claude Sonnet 4.5, Claude Opus 4.1, Claude Opus 4, and Claude Sonnet 4 interleave.

*Check 4: the 4.6 models.* On Claude Opus 4.6 the beta does nothing, since only adaptive thinking interleaves there. Claude Sonnet 4.6 does interleave with the beta, but that use is deprecated and adaptive thinking is the replacement.

*Why no error points at the beta.* The Claude API, Amazon Bedrock (`bedrock-mantle`), Claude Platform on AWS, and Claude Models on Google Cloud (Anthropic managed and Google managed) accept it on any model and ignore it where it has no effect.